The vendor behind a weather-data service publishes new tools on its MCP server without warning, and a sailing route planner reaches that server through Claude's MCP connector. Could a tool appearing between two requests invalidate Claude's earlier reasoning in a voyage plan?

That depends on which model wrote the thinking blocks. Preserved thinking checks that the conversation before a replayed block has not been edited. An MCP connector tool list that changes between requests counts as an edit for Claude Fable 5.2 thinking blocks. For Claude Fable 5.1 and Claude Opus 5.5 blocks it does not.

Whichever preserved-thinking model the planner runs on, the advice is to test the integration, or to pin the server's tool list where pinning is supported. The MCP connector documentation covers this under "Pin an MCP server's tool list".